**The Linked billing token endpoint: `https://auth.claude.com/v1/oauth/token`**

`https://auth.claude.com/v1/oauth/token` is where an app refreshes a customer's OAuth access token in Claude Platform Linked billing, part of the Claude Platform OAuth beta. That access token can bill only the one customer it belongs to. The app sends a POST whose JSON body carries five fields: `grant_type`, `refresh_token`, `client_id`, `client_assertion_type`, and `client_assertion`. The `client_id` is the app's ID, which begins with `clid_`, and `client_assertion` is the JWT that authenticates the app to `auth.claude.com`. In Python, the body looks like this:

```python
request = {
    "grant_type": "refresh_token",
    "refresh_token": stored_refresh_token,
    "client_id": "clid_01ABcDeFgHiJkLmNoPqRsTuV",
    "client_assertion_type": "urn:ietf:params:oauth:client-assertion-type:jwt-bearer",
    "client_assertion": assertion_jwt,
}
```